**Runbook: when an engineer changes teams or leaves (Admin API, Python)**

Personnel changes come down to three Admin API calls. The Admin API manages an Anthropic organization rather than sending messages, and Python SDK releases from August 26, 2026 on expose it as `client.beta.organization`. Below, `client` is the default SDK client, which reads an Admin API key (`sk-ant-admin...`) from `ANTHROPIC_API_KEY`.

**1. Find the person's user ID.** Print the member list and look for the email address.

```python
for user in client.beta.organization.users.list(limit=10):
    print(f"{user.id}: {user.email} ({user.role})")
```

Expect every member in the output, even in an organization of several hundred people. The value 10 sets how many members arrive per page, and the Python iterator requests further pages by itself until none remain.

**2a. For a change of duties, update the role.** The person stays in the organization with a new role.

```python
client.beta.organization.users.update("user_...", role="developer")
```

**2b. For a departure, remove the member.** Only the user ID is passed.

```python
client.beta.organization.users.remove("user_...")
```

**3. Deal with API keys that should stop working.** Deactivation is done through the key's update call by setting `status="inactive"`. The same call renames a key through `name`, and both can be sent at once:

```python
client.beta.organization.api_keys.update("apikey_...", status="inactive", name="New Key Name")
```

Note the difference in verbs between the two resources. A member leaves through `users.remove`, while a key is switched off through `api_keys.update`. The first argument also differs: members are addressed by a `user_...` ID and keys by an `apikey_...` ID.